Code at a smart-thermostat maker reads only the verdict and category from its issue-sorting agent on Claude Sonnet 5, yet the agent writes a summary each time. Tightening the final-answer instruction in the prompt cuts output tokens. Anthropic measured this on August 18, 2026, on a 20-issue triage job on Claude Sonnet 5 with prompt caching on, thinking at the model's default, and three runs per instruction. The original asked for two lines, `LABEL:` and `SUMMARY:`. The shorter version read:

```text
4. Finish with exactly one line in this form: DECISION | LABEL | REASON where DECISION is one of: triage-now, needs-info, close-duplicate; LABEL is one of: bug-confirmed, needs-more-info, duplicate-candidate, feature-request, upstream-issue, perf, ui-polish; REASON is one clause under 15 words. Output nothing after that line.
```

It used 39% fewer output tokens than the two-line answer and cost 13% less per run at list prices.